A parent organization sits at the top of each Claude Enterprise tenant, and a tenant has exactly one. It is the container that centralizes identity. Linked to it are claude.ai organizations, where users chat and store content, and Claude Console organizations, where users manage Claude API workloads. A Claude Console organization can also exist with no parent. That standalone organization belongs to no Claude Enterprise tenant and uses Admin API keys with the Compliance API.